On November 1, controller Samuel froze October's token figures for his monthly close. A few days later a rerun gave slightly different numbers, and he suspected a bug in the export. The export calls the legacy Claude Enterprise endpoint `GET /v1/organizations/analytics/usage_report` with an API key that has the `read:analytics` scope, and it is working as designed.

Values from this endpoint can be revised as late events arrive and reconciliation runs. Revisions continue until about 7 days after the end of the calendar month that the usage falls in, so values for October 1 can change until about November 7. Samuel marks the first pull as provisional and schedules the final one for after that window has passed. New integrations should use `GET /v1/organizations/analytics/usage` in the Usage and Cost Analytics API instead.